Mutter serves as the window manager and Tint2 as the panel in the desktop environment for Claude's computer use tool (`computer_toolset_20260801`). Together they make up a lightweight UI running on Linux, whose purpose is to give Claude a consistent graphical interface to interact with. The environment also ships with preinstalled Linux applications that Claude can use to complete tasks, among them Firefox, LibreOffice, text editors and file managers.